**Glossary: the vocabulary of tool selection in the Claude API**

**Tool.** A function that a developer describes to Claude with a name, a description and a JSON Schema for its inputs. The request's `tool_choice` object governs whether Claude calls it.

**`auto`.** The value `{"type": "auto"}` leaves the decision to Claude, and it applies whenever a request has no `tool_choice`. A call is possible but never promised, so code that depends on one has to look for it in the response and retry if it is absent.

**`any`.** With `{"type": "any"}`, at least one tool call is mandatory and Claude picks the tool.

**`tool`.** With `{"type": "tool", "name": "..."}`, the developer picks, and Claude must call the named tool.

**Forced tool use.** The collective term for `any` and `tool`. Claude Fable 5 and Claude Opus 5 accept it. Claude Fable 5.1 and 5.2, Mythos 5.1 and 5.2, Opus 5.5 and 5.6, and Sonnet 5.5 and 5.6 answer it with a 400.

**`none`.** The value `{"type": "none"}` bars Claude from calling tools. Models that refuse forced tool use still take `none`, just as they take `auto`.

**Parallel tool use.** Claude's default freedom to request several tool calls in one response.

**`disable_parallel_tool_use`.** A boolean that sits inside the `tool_choice` object and limits a response to a single call:

```json
{"type": "auto", "disable_parallel_tool_use": true}
```

**At most one, exactly one.** The flag sets a ceiling, and a forcing value sets a floor. "Exactly one" needs both, so it exists only on models that support `any` or `tool`. On the other models, the flag with `auto` yields zero calls or one.